**Q: My saved availability table says one of the latency features isn't offered for our Claude setup. Fine to drop it from the test plan?**

Check one more place first. Before marking a latency lever (a change that could reduce the wait) as "not available" in a measured latency search, fetch that lever's current documentation page and confirm it there. A cached availability table alone is not enough.

The reason is that a skip is the one decision the eval never gets to correct. A measured search weighs many changes to a Claude API workload on an eval, and a lever you include gets measured there. A lever excluded by mistake never runs, so no result will reveal the error.